Denise cares for two kids and a bakery's ordering, and her tasks end up scribbled on receipts. The Claude iOS app, on any Claude plan, can put them into Apple's Reminders app instead. When she says, "Add milk and eggs to my grocery list," Claude requests Reminders access if it hasn't been granted and adds the items to that existing list. "Remind me to call the dentist tomorrow at 2 PM" creates a new reminder with a due date. Claude can also set priorities and notes, and it can manage recurring reminders for regular tasks such as a weekly flour order.

Lists themselves are off limits. Claude cannot create or edit reminder lists, only the items within existing ones. If Denise wants a separate bakery list, that list has to exist in Reminders before Claude can fill it.